"Restrict organization creation" is a toggle that owners of a Claude organization see under Security on the Organization and access page. It appears once the organization's domains are verified. Turning it on prevents users from creating new Claude or Claude Console organizations with any of the verified domains, and that restriction includes personal accounts.